A release manager is shipping an update that rewrites the shopping assistant's instructions and adds one new tool. Many customers have saved chats on `claude-sonnet-5-5` that they will reopen the next day, and she asks whether those chats will resume cleanly.

They may not. The deployment guide of the anthropics/commerce-agents repository warns that the signed thinking of the Claude 5.5 models also covers the system prompt and the tool list, not only the conversation before it. When a release changes either one, the API can refuse the stored `thinking` blocks.

The guide gives two remedies: start a new session, or drop the stored `thinking` blocks. The same step is needed when an earlier model compacted a conversation that then returns to a 5.5 model. Her release plan should include one of the two for existing sessions.